**I'm a new admin. After I edit settings in the console, do I have to tell everybody to restart Claude Code?**

Usually not. Claude Code polls hourly during active sessions for changes to server-managed settings, the organization-wide configuration available on Team and Enterprise plans, and most updates take effect in running sessions with no restart. Some changes wait for the next launch, though. Those include OpenTelemetry exporter configuration, the `model` key, and the removal of a variable from the `env` block. So if you delete an environment variable or switch the `model` value, a developer's open session won't reflect it until they start Claude Code again.